`betaAutoResumeMiddleware` is a middleware in the Anthropic TypeScript SDK that finishes turns which stop early, so that a single call returns the whole turn. It acts when a response stops at `max_tokens`, at the server timeout or at `pause_turn`. In each case it resumes the turn and delivers all the output as one response. Three kinds of request fall outside it: requests that set `thread`, `countTokens()` calls and batches. These do not get the `resumption-2026-10-08` beta, so pass it in `betas` if one of them needs it.